Claude Managed Agents, the beta feature for running agents in sandboxed sessions, is not eligible for HIPAA. The status applies to all Managed Agents sub-features. Cloud environments, the `type: cloud` configurations that define the sandbox where an agent runs, are among them. The applicable endpoints are `/v1/agents`, `/v1/sessions`, and `/v1/environments`.